`No private key found` is the message that appears when a Git commit signed with an SSH key file fails in Claude Code's Bash sandbox, where Claude's shell commands run when Bash sandboxing is on. To fix it, add the private key file to the sandbox's `filesystem.allowRead` list. Once it is on that list, any sandboxed command can read the private key.